**Quick check: Mixpanel is one of the analytics servers bundled with Anthropic's product-management plugin, correct?**

It isn't bundled. The product-management plugin in anthropics/knowledge-work-plugins includes two MCP servers for its `~~product analytics` category, and those are Amplitude and Pendo. Mixpanel appears among the other options for that category, together with Heap and FullStory. The placeholder `~~product analytics` stands for whichever analytics tool you connect, and the plugin's CONNECTORS.md says any MCP server in a category works. A team on Mixpanel can therefore use a Mixpanel MCP server, but the servers that come included with the plugin are the Amplitude and Pendo ones.